# The default allowed domains in Claude Code cloud environments

Every Claude Code cloud session runs in a cloud environment, which controls the session's network access. Cloud sessions are available on Pro, Max, Ultra, and Team plans, and to Enterprise users whose seat includes Claude Code. A newly created environment is set to **Limited** access with **Allow package managers** checked, and under those settings a session can reach a default list of domains. Despite the checkbox's name, the list extends well beyond package registries. One exception applies: where an organization has the unified HIPAA configuration applied, that configuration's network access rules describe which domains sessions can reach.

Anthropic's own services make up one group of nine hosts: api.anthropic.com, docs.claude.com, platform.claude.com, code.claude.com, claude.ai, claude.com, support.claude.com, anthropic.com and www.anthropic.com.

A second group covers version control across three providers. For GitHub it includes github.com, api.github.com, raw.githubusercontent.com, codeload.github.com, gist.github.com and npm.pkg.github.com. GitLab is represented by gitlab.com and registry.gitlab.com, and Bitbucket by bitbucket.org and api.bitbucket.org.

Cloud platforms form a third group, and several of its entries are wildcards. Google Cloud appears as cloud.google.com and `*.googleapis.com`. Microsoft and Azure appear as azure.com, dev.azure.com, `*.microsoftonline.com` and packages.microsoft.com. AWS is covered by `*.amazonaws.com` and `*.api.aws`. Oracle and Java contribute oracle.com and java.com, and `*.r2.cloudflarestorage.com` is listed as well.

The remaining groups cover container registries, language package managers, Linux distributions, development tools, monitoring services and content delivery hosts.